**Collecting Claude's tool calls with `tool_calls`**

`tool_calls` is the list that the Claude Cookbook notebook "Encouraging parallel tool calls with a batch tool" (published March 5, 2025) builds from a Claude Messages API response in the Anthropic Python SDK. It keeps each content block whose `type` is `"tool_use"`, meaning a request from Claude to run a tool, and leaves out text and thinking blocks.

```python
tool_calls = [block for block in response.content if block.type == "tool_use"]
```

Here `response` is the value returned by `client.messages.create(...)`. The result is always a list, so the same line works whether Claude asked for one tool or for several in that turn.